**New seller here. I offer the same mug in several colours on Etsy, and I'd like shoppers to see the matching picture when they pick one. Is there a Claude plugin feature for that?**

There is. The `photos-for-options` skill, part of the Bulk Photo & Video Upload for Etsy plugin in the Claude marketplace, links a listing's photos to its options. Options are the choices a buyer makes on an Etsy listing, such as colours or styles. The stated purpose of the linking is that buyers see the right picture when they choose.

The plugin's listing says to use this skill when a seller wants variation photos or a photo for each colour, which matches your mugs.